**I've already resized my screenshot to fit the Claude model's limits. What do I ask for, and how do I get 0-to-1 values?**

*First time doing UI location with the Claude API, so I'm unsure which width and height to divide by.*

Request pixel coordinates explicitly in the prompt, for instance: "Return the click point for the Submit button as `[x, y]` in pixel coordinates." Because you pre-resized the screenshot, the answer applies to the uploaded file directly.

Do any normalization in your own code, dividing x and y by the width and height of the image you sent. Two other sizes are tempting and wrong: the original dimensions from before your resize, and the padded dimensions that Claude produces by extending the bottom and right edges to multiples of 28 pixels.